A high- or critical-risk matter with no outside law firm assigned gets flagged each time the weekly status drafts are run. The same report lists every other matter lacking assigned outside counsel, along with matters where counsel is assigned but the log records no email address. Counsel finds both lists under the Anomalies heading of `_summary.md`, the run summary produced by the `/oc-status` skill in litigation-legal, part of Anthropic's claude-for-legal GitHub repository.